A real-estate listing assistant on Claude Platform on AWS recently started using its safety data bucket. Newer flagged messages open, but several older ones keep answering 404.

On Claude Platform on AWS and Claude Models on Google Cloud (Anthropic managed), a lasting 404 on a Safety Cases API message read (a request to read a flagged message) has these possible causes, beyond expiry, no longer being flagged, or not being listed in any Safety Case:

* The message was sent with a user profile.
* It was sent before the workspace started using its safety data bucket.
* It was sent before message reads became available on the platform.
* It has no stored copy.

The developer can compare send dates with the date the bucket came into use. Code should also expect that a message without a stored copy returns either a 404 or no content.